Knowing where to stand on an Indian Railways platform depends on where a particular coach will stop, and some passengers also need to locate the accessible coaches. Both pieces of information can be requested in a Claude conversation. The connector that returns a coach's stopping point on the platform and the location of accessible coaches is RailCore, listed in the Claude marketplace.